One page of agent versions from the Claude API holds at most 20 results unless the request asks for a different size, and no page can be set above 100. These numbers apply to List Agent Versions, a beta Managed Agents endpoint. A caller who wants the largest page passes 100 in the optional int32 query parameter that controls page size, which is `limit`:

```
GET /v1/agents/{agent_id}/versions?limit=100
```